Pulling a sample for a revenue, procure-to-pay (P2P), IT general controls (ITGC) or close control, and planning quarterly or annual Sarbanes-Oxley (SOX) 404 testing, are jobs that the Finance plugin for Claude assigns to one skill. It produces sample selections, workpapers for testing and assessments of controls. That skill is `sox-testing`, one of eight in the plugin.